Adding a second Claude model to cut cost changes an application's architecture, so it needs the validation that an architecture change gets. The measured evidence supports exactly two layouts. One keeps a cheaper model in charge of the loop and calls on a frontier model for hard decisions. The other puts the frontier model in charge of planning and hands bulk work to cheaper workers. The first is the advisor pattern and the second is the orchestrator pattern.